**Q: My handler swallows `domain_already_exists` everywhere, since a duplicate means the rule is already there. Safe?**

That is safe for adds, but an update needs its own handling. In the Claude Tag API (beta, Claude Enterprise organizations only), this `409` means the Bundle already has a domain entry with the same `match` and `action`, and its ID is in `error.details.domain_id`.

After an add, use the existing entry, because it has the same effect as the one you sent.

After an update, the entry that you tried to change is untouched and keeps allowing or blocking what it did before. Swallowing the error leaves that old behavior in place. If the existing entry replaces the one you were editing, delete the one you tried to update.